# Questions and answers: the policy message in Claude Desktop sessions

**When does Claude Desktop check whether my organization's policy is in effect?**
From version 5.1231.0, Claude Desktop asks whenever it starts Claude Code on your device for a session in the Code tab or the Claude tab. The question is whether Claude Code applies the managed policy values that Claude Desktop sent, or whether Claude Code's own managed settings replace them.

**Will a missing limit stop my session?**
No. The session keeps going. Claude Desktop reports the gap in a Code session and on the device. It also reports to your organization's collector if an administrator set `otlpEndpoint` and didn't set `otlpDesktopLogLevel` to `off`.

**What does the message look like?**
It opens with `Your organization's policy isn't fully applied on this computer` and then names each missing limit, for example `sandbox.enabled: true`.

**Why doesn't it show a folder or command?**
The message omits some values, such as folders, commands, and addresses. They have to be looked up in the organization's configuration.

**I work in the Claude tab. Would I see it?**
No. Sessions in the Claude tab are checked, but the message appears only in Code sessions.

**Why did it appear after several turns?**
If Claude Code answered that it doesn't apply the sent values, Claude Desktop 19.56994.0 or later checks again after every turn. A limit found missing on a later check produces the message at that point.

**How will I know that the limits are back?**
On 19.56994.0 or later, a session that displayed the message adds the line "Your organization's policy applies on this computer again." when no limit is missing any longer.